**Two sessions, one agent, different abilities**

Two sessions that reference the same Claude Managed Agents agent can differ in whether the agent may start background workflow runs. Take one created before an update that disabled dynamic workflows and one created after it: the first still has them on, and the second has them off. The explanation is that a session copies the agent's `workflows` setting at creation and later agent changes don't alter that copy. Managed Agents is in beta, and Amazon Bedrock doesn't support the `multiagent_20261001` type that holds this setting.